**Q: What should my protocol spell out about collecting prompted and unprompted adverse events, and over what period? I'm following the template in Anthropic's anthropics/healthcare clinical-trial-protocol skill.**

Section 8.3.4 of that template gives several instructions. Describe which adverse events will be collected as solicited events, meaning those specifically asked about, and describe how unsolicited events will be captured. Plan the reporting and data collection system to avoid double capture, where one event is recorded as both unsolicited and solicited. Include the time period of collection, for which the template's example is Days 0-28. Finally, note how long serious adverse events are collected, which the template says is usually through the entire study.